**How do I stop an agent from changing a shared glossary kept in a Managed Agents memory store?**

Set `access` to `"read_only"` on the `memory_store` entry in the session's `resources[]`. Leaving the field out gives `"read_write"`, which lets the agent create, edit and delete files under the mount.

```python
{"type": "memory_store", "memory_store_id": store.id, "access": "read_only"}
```

Enforcement depends on where the Claude Managed Agents session runs. Cloud sandboxes make the mount read-only at the filesystem level. Self-hosted sandboxes hold a synced local copy, and there `"read_only"` is enforced only by the worker's `write` and `edit` tools and by the upload path, so `bash` can still alter the local copy. Memory stores are a public beta feature.